# Prompt Cache Controls and Warnings in Claude Code

Claude Code, Anthropic's agentic coding tool for the terminal, uses prompt caching, and cached content has a TTL (time to live), the period for which it stays available. Version 2.1.108 gave users direct control over that period and made cache-related costs easier to notice.

## Choosing a TTL

Two environment variables arrived in 2.1.108. `ENABLE_PROMPT_CACHING_1H` opts into a 1-hour prompt cache TTL, and it applies on API key, Bedrock, Vertex and Foundry. `FORCE_PROMPT_CACHING_5M` forces a 5-minute TTL. The Bedrock-specific variable `ENABLE_PROMPT_CACHING_1H_BEDROCK` was marked deprecated in that release, though Claude Code still honors it.

## Warnings about running uncached

The same release added two cautions. The first appears in `/model`, the command for changing models. When a user switches models in the middle of a conversation, `/model` warns before making the change, because the next response re-reads the full history uncached. The second appears at launch: if prompt caching has been disabled through any of the `DISABLE_PROMPT_CACHING*` environment variables, Claude Code shows a warning at startup.

## A second startup warning

The caching notice is not the only message that can appear when Claude Code starts. An earlier release, 2.1.105, changed how skill descriptions are handled. It raised the listing cap on a description from 250 characters to 1,536 characters, and it added a startup warning for cases where descriptions are truncated. A user of 2.1.108 may therefore meet two unrelated startup warnings, one saying that caching is disabled by an environment variable and one saying that skill descriptions were cut short.